**Questions and answers: is Claude in Chrome the right tool for a messy Google Drive?**

*I have years of unsorted files and never get around to fixing them. What can do the sorting for me?*
Claude in Chrome is suited to this job. It goes through the Drive, creates a folder structure and moves files into place while you do something else. Duplicates and old files are flagged for your review, so your part is approving changes.

*Does it copy my files somewhere to work on them?*
No downloading or uploading takes place. Claude in Chrome works in Google Drive through the browser, using the interface that you would use yourself. From there it can see your files, create folders and move things around.

*Is there a technical setup?*
You install the browser extension, which is available to all paid subscribers, and log into Google Drive in Chrome before you start. Your existing login is enough, with no API keys or integrations.

*My Drive is very large. Should I hand over all of it at once?*
Starting smaller is advisable. Ask Claude to handle one part first, for example a single folder, only your Downloads, or only files from the past year. That first pass shows you how Claude organizes, and you can expand from there to the whole Drive.

*What might the result look like?*
In one sample run, Claude built folders such as Work, Finance, Photos, Personal, Projects and Reference from what it found. It left an Archive folder empty while it waited for approval on the old files, and it deleted none of the duplicates that it had listed.